After initial setup, a backend developer opens a chat and finds that the lead agent has no helpers to hand research to. In Anthropic's Deal Desk workshop on the Claude Managed Agents API, `./bin/setup.sh` creates the coordinator agent at v1 with no roster, the list of sub-agents it can delegate to. A second script adds the roster:

```bash
./bin/enable-multiagent.sh
```

It adds the sub-agent roster to the coordinator, which becomes v2. The workshop has attendees run it midway through, but running it during initial setup is also safe. Deal Desk's sessions always use the latest agent version, so once `enable-multiagent.sh` has run, the new sessions that the developer creates get the sub-agent roster.